Noor clones a client's repository, starts her coding tool, and is asked to approve an extra request header that the project's settings define. She has not seen this prompt before and wants to know what triggers it.

The variable involved is `ANTHROPIC_CUSTOM_HEADERS`. Claude Code 2.1.251 changed it to require approval under two conditions together. First, the value comes from managed settings or project settings. Second, it sets one of these kinds of header: a credential header, an org/tenant header, a routing header, or an API-behavior header. `Authorization` and `Host` are examples of headers that trigger the approval.

In Noor's case the client's project settings set `Authorization` through `ANTHROPIC_CUSTOM_HEADERS`, so both conditions hold and Claude Code asks for approval. She can read the header in the project's settings before she answers.